**One Code approval that applies to all projects**

An approval that follows the user across every project is stored as an allow rule in their Claude Code settings. Claude Desktop (20.12914.0 or later) writes that rule when the user clicks **Always allow** on a Code session's prompt for a local Microsoft 365 connector write tool. Eleven send and calendar-related tools don't get this option. The reach is narrower in WSL and on SSH hosts, where permission is limited to the session in which it was given. For SSH only, version 20.24353.0 onward can carry the approval into subsequent sessions on the same host.